**When Claude says there is nothing running**

Teacher and department head Malik posts `@Claude !fast` as a top-level message in a Slack planning channel, hoping for quicker lesson outlines. Claude replies `No session is running in this channel.`

In Claude Tag (Claude working in Slack), `!fast` turns on fast mode, faster output at a higher cost per token, for a session: a running conversation. Threads Claude takes part in have sessions, but only some channels have their own. Malik's channel has none, so he runs `!fast` in a thread.

A related reply, `No session is running here, so there is nothing to switch.`, follows `!fast off` in a thread where Claude has no session. If fast mode was turned on at the top level, send `@Claude !fast off` there too, not under Claude's confirmation. Otherwise do nothing, because a new session in the thread starts at standard speed.